**List order can decide which agent version runs (Anthropic Terraform provider)**

Position matters for one kind of multiagent list entry. In the example, deleting `planner` moves `checker` up a slot, and `checker` is then given its agent's latest version, just as it was when first applied. Had the list been left alone, `checker` would have kept its version even after the agent published a newer one. This is how the Anthropic Terraform provider treats a `predefined_agents` entry, under `subagents` or `workflows`, that sets only an `id`.

```hcl
predefined_agents = [
  { agent = { id = anthropic_beta_agent.planner.id } },
  { agent = { id = anthropic_beta_agent.checker.id } },
]
```